**Q: Only want the batch limits from the Claude API's org rate limits listing. Can the server filter?**

It can. Add the optional `group_type` query parameter to `GET /v1/organizations/rate_limits`, and only entries of that group type are returned. Each entry covers one rate-limit group, meaning a model family or an API-surface category. The parameter accepts six values: `batch`, `files`, `model_group`, `skills`, `token_count` and `web_search`. For the Message Batches API, use `batch`:

```bash
curl "https://api.anthropic.com/v1/organizations/rate_limits?group_type=batch" \
    -H 'anthropic-version: 2026-10-21' \
    -H "Authorization: Bearer $ANTHROPIC_API_KEY"
```

Swap in `model_group` to see just the model families, or leave `group_type` off entirely to skip this filter.